**How broad or narrow can a Claude API federation rule get when matching SPIFFE IDs?**

The `subject_prefix` matcher in an Anthropic federation rule is compared with the token's `sub`, the workload's SPIFFE ID. Three widths show the range:

| `subject_prefix` | Matches |
|---|---|
| `spiffe://prod.example.com/ns/inference/sa/worker` | one workload |
| `spiffe://prod.example.com/ns/inference/*` | every workload registered under that namespace |
| `spiffe://prod.example.com/*` | every workload in the trust domain |

Pinning to one workload means writing the full SPIFFE ID with no trailing `*`. Pick the narrowest width that fits your use case. The namespace form is appropriate only if every workload under that path should map to the same Anthropic service account. Set `audience` on the rule as well.